`session.start` and `session.stop` both changed for Claude Code mods in version 2.1.335 (December 3, 2026). Inside its `session.start` hook, a mod was allowed to call `on()`, so it can register hooks based on a fetch or an MCP call. The `session.stop` mod event received two additions, `source` and `via`, which say who sent the Stop and how it arrived.